`BatchCreateParams` describes a new Claude Message Batches API batch in the Anthropic Java SDK. Each `addRequest(...)` call adds a request made of a `customId` and its message parameters. Passing the built object to `create` returns a `MessageBatch`, which exposes `id()` and `processingStatus()`. Both classes come from `com.anthropic.models.messages.batches`.

```java
import com.anthropic.models.messages.batches.BatchCreateParams;
import com.anthropic.models.messages.batches.MessageBatch;

MessageBatch batch = client.messages().batches().create(BatchCreateParams.builder()
    .addRequest(BatchCreateParams.Request.builder()
        .customId("request-1")
        .params(BatchCreateParams.Request.Params.builder()
            .model("claude-opus-5-6")
            .maxTokens(16000L)
            .addUserMessage("Summarize climate change impacts")
            .build())
        .build())
    .build());

System.out.println(batch.id() + " " + batch.processingStatus());
```